Two weeks after asking a gear shop for a quote, a customer sends an updated package with a new material. The next morning the same buyer emails replies to the shop's open questions. The inside sales rep worries that one job will now show up three times.

The `customer-inquiry-intake` skill in the Claude for Manufacturing plugin covers both arrivals with one mechanism. When a request for quote (RFQ) revises an earlier one, it tells Claude to detect that and link the two, and not to create a duplicate inquiry. Customer answers to open questions work the same way: they revise the existing inquiry and do not start a new one.

The buyer's reply is treated as new material. It re-enters at the extraction step with its own source reference, and the bid/no-bid recommendation is re-scored on the fuller picture. The rep still has one inquiry.